**Tutorial: two subcommands for a batch admin tool in Go**

An on-call engineer who looks after Claude Message Batches (groups of Messages API requests processed asynchronously) often wants two quick actions from a terminal: see which batches exist, and stop one. Both fit in a few lines with the Claude Go SDK's `client.Messages.Batches` service.

The `list` subcommand relies on `ListAutoPaging`. Because it covers batches in general, it receives no batch ID, only the context and an `anthropic.MessageBatchListParams` value. The `Limit` field in that struct is filled through the `anthropic.Int` helper.

```go
iter := client.Messages.Batches.ListAutoPaging(ctx, anthropic.MessageBatchListParams{Limit: anthropic.Int(20)})
for iter.Next() {
    fmt.Println(iter.Current().ID)
}
if err := iter.Err(); err != nil {
    log.Fatal(err)
}
```

Notice the single variable on the left of the first line. `ListAutoPaging` hands back an iterator and no error value. `iter.Next()` moves forward, `iter.Current()` yields the batch at that position, and a failure shows up in `iter.Err()`, which the tool reads once the loop has finished.

For the `stop` subcommand, the engineer pastes one of the printed IDs, held below in `id`:

```go
canceled, err := client.Messages.Batches.Cancel(ctx, id, anthropic.MessageBatchCancelParams{})
if err != nil {
    log.Fatal(err)
}
fmt.Println(canceled.ProcessingStatus) // "canceling"
```

`Cancel` differs from the listing call on both sides. It returns a value together with an `err`, which is checked right away, and it expects three arguments: context, batch ID and an `anthropic.MessageBatchCancelParams` struct. That last argument stays even though no field in it is set. The tool prints `canceling` as the processing status of the returned batch.